**Briefing: Limits on Which Documents `/claim-chart` Uses**

The `/claim-chart` skill, which builds patent and civil element charts in the litigation-legal plugin of Anthropic's anthropics/claude-for-legal repository, places two limits on the material Claude works from.

**Documents from disclosure or discovery.** Before working with a set of litigation documents, Claude is told to ask: "Were any of these documents obtained through disclosure or discovery in legal proceedings?" If the answer is yes, the skill describes these rules:

- *England & Wales (CPR 31.22).* Documents obtained through disclosure are subject to the implied undertaking. They may be used only for the proceedings in which they were disclosed, unless the court grants permission, the disclosing party consents, or the document has been read in open court. Use for a different matter, a different claim, or a commercial purpose without permission is a contempt.
- *United States.* Protective orders and Rule 26(c) may impose similar restrictions, and the order should be checked.
- *Elsewhere.* Similar restrictions commonly apply, and the local rule should be checked.

Claude then seeks confirmation that the use falls within the same proceedings, has permission or consent, or involves documents that are now public. Without confirmation, it is to flag: "⚠️ Disclosed documents may have use restrictions. Confirm this use is permitted before proceeding."

**Files from other matters.** Matter workspaces, which keep per-matter files, are disabled by default for in-house users, who get practice-level context instead. Where workspaces are enabled, the skill says never to read another matter's files unless `Cross-matter context` is `on`. If none is active, Claude asks the user to run `/litigation-legal:matter-workspace switch <slug>` or say `practice-level`.